A negotiation-practice simulator for sales teams begins with easy pleasantries and asks the model to try harder once pricing comes up. It runs on Claude Opus 5 with reasoning switched off, and the session dies at that moment.

The step up is a per-message effort change, which sets a new level partway through a conversation. While thinking is off, the Claude API rejects a change to a different level with this 400 `invalid_request_error`:

```text
messages.{i}: output_config.effort '{level}' differs from the '{current}' in effect before it; effort cannot change when thinking is disabled on this model. Use effort '{current}', or enable thinking.
```

"Disabled" here includes `"between_tools"` on Claude Sonnet 5.5. The simulator can remove the change and run at one level, or use adaptive thinking by omitting `thinking` or sending `{"type": "adaptive"}`.